# Worked example: issuing a first hold with `/legal-hold --issue`

Suppose in-house counsel using the litigation-legal plugin from Anthropic's claude-for-legal repository runs the `legal-hold` skill with `--issue` on a matter already in the matter log, with an effective date of 2026-03-02. A legal hold tells custodians (people likely to hold relevant material) to preserve it.

**The draft.** With no house template configured, the default is used. It is marked "PRIVILEGED & CONFIDENTIAL — ATTORNEY-CLIENT COMMUNICATION", gives one non-prejudicial sentence about the dispute or investigation, and numbers the scope items to be preserved effective immediately.

**The preview.** The skill has Claude add a closing note, the send gate, to the in-chat preview. It labels the text a draft that a licensed attorney reviews, approves and issues, since issuance creates preservation obligations the company will be judged on in a later spoliation argument and the notice may be discoverable. The note is removed before custodians receive the notice.

**The files.** The `docx` skill produces `legal-hold-v1.docx` in `~/.claude/plugins/config/claude-for-legal/litigation-legal/matters/[slug]/`. The matter's `history.md` gains this entry:

```
## 2026-03-02 — Legal hold issued

Hold issued to [N] custodians: [list].
Scope: [one-line summary].
Next refresh: 2026-09-02.
```

The matter's row in `_log.yaml` becomes:

```yaml
legal_hold:
  issued: true
  issued_date: 2026-03-02
  scope: "[one-line summary]"
  custodians: [list]
  last_refresh: 2026-03-02
  next_refresh: 2026-09-02
  released: null
```

On first issuance `last_refresh` matches `issued_date`, and `next_refresh` defaults to six months later.